Priya writes an agent for a recipe website. Some of her home-made filters only answer yes or no, such as rejecting a tool call with malformed arguments. Others change the content, such as converting measurements in a fetched recipe. She wants to organize them in a way that matches where the Model Context Protocol (MCP) is heading.

The MCP Interceptors Working Group draws the same line. Its initial charter, dated 2026-04-21, plans interceptors as a new MCP primitive with two types. Validators inspect and return pass/fail decisions. Mutators transform context payloads. Priya's malformed-argument check corresponds to a validator, and her measurement converter corresponds to a mutator. She can sort her filters by asking whether each one judges the content or changes it. The primitive was only planned at that date: its proposal, SEP-1763, had Draft status.